**Q: Suppose I tell Claude "cite your sources" and the answer is packed with statistics. Under discernment-nudge, all those numbers still earn a closing list of questions to verify, right?**

No. Anthropic's discernment-nudge skill, in the anthropics/skills repository, says that when a user asks Claude to double-check, cite sources or flag what it's unsure about, Claude should do the verifying inside the answer and skip the nudge, its closing follow-up questions. That means naming the source next to each figure and flagging the shaky ones inline. The rule wins even when the answer is full of statistics, studies or estimates that would normally be flagged. The user has already taken a critical frame, and the skill says a nudge on top "reads as not having listened."